**One GitHub issuer sits behind both our `org:admin` rule and our deploy rules. Can a script still modify that issuer?**

A script that authenticates with OAuth can't. In Claude Platform's Workload Identity Federation (WIF), a federation issuer registers an identity provider, and federation rules bind that issuer to service accounts. The Admin API doesn't let an OAuth caller update an issuer that backs any rule whose `oauth_scope` is something other than `workspace:developer` or `workspace:inference`. Your `org:admin` rule falls outside those two scopes, so it blocks the update even if every deploy rule uses `workspace:developer`.

For an issuer whose rules all stay within those two scopes, send `POST` to `/v1/organizations/federation_issuers/{issuer_id}` to update it. A `GET` on the same path reads a single issuer.